# Telling Claude which tabs are open, in Python

A price-comparison agent opens several shops side by side. Its developer planned to paste a list of open pages into the prompt so that Claude could keep track of them.

The beta browser toolset in the Anthropic Python SDK has a dedicated place for that information, and every driver must fill it. A driver is your `BetaAbstractBrowserToolset20260801` subclass that operates the browser. Its state report covers every open tab and whatever changed since the previous report. Implement it as `_browser_state(self, context)` and return a `BetaBrowserState`. Each tab is a `BetaBrowserStateTabEntryParam` carrying `tab_id`, `title`, `url` and a boolean `active`.

```python
def _browser_state(self, context: BetaToolsetCallContext) -> BetaBrowserState:
    return BetaBrowserState(
        tabs=[
            BetaBrowserStateTabEntryParam(
                tab_id=tab.id,
                title=tab.title,
                url=tab.url,
                active=tab.id == self.backend.active,
            )
            for tab in self.backend.tabs()
        ],
        state_changes=self.backend.drain_changes(),
    )
```

`self.backend` is your own wrapper around a browser automation library, such as Playwright.